Suppose a Keycloak administrator has just changed the roles in a realm that accepts workload authorization grants from a self-hosted Claude Managed Agents deployment. The follow-up is to confirm that `did not accept` shows in the session's deployment log whenever the test agent calls a tool whose role its user is missing. Roles are taken away one at a time, with all the others left in place. This procedure, repeated after every change to roles, is the role removal test.